**Lecture notes: what the status code tells you when a Files API call fails**

Three HTTP status codes cover the common failures of the Claude Files API, the service that stores an upload once and lets later requests point to it by `file_id`. Two of the codes are narrow and one is broad.

*404* means that the `file_id` doesn't exist or that the caller has no access to it. *413* means that a single file is larger than 500 MB. *400* is shared by five causes:

1. The file type doesn't fit the content block type, as with an image placed in a document block.
2. The caller tried to download a file that it had uploaded.
3. The file is bigger than the context window.
4. The file name is invalid.
5. The organization has reached its 1 TB storage limit.

The two storage limits therefore land on different codes. An oversized file produces 413 "file too large", while a full organization produces 400 "storage limit exceeded". A handler that treats only 413 as a space problem misses the second case.

Cause 2 follows from metadata: uploads carry `"downloadable": false`. Files created by skills or the code execution tool can be downloaded, and so can files that an agent in Managed Agents writes to `/mnt/session/outputs/`.

Because 400 is ambiguous, read the body as well. The 404 case shows the layout:

```json
{
  "type": "error",
  "error": {
    "type": "not_found_error",
    "message": "File `file_011CNha8iCJcU1wXNR6q4V8w` not found."
  },
  "request_id": "req_011CQFYcrRp7mCHLDsAYT8Qt"
}
```

The outer `type` is `"error"`, the inner `error` object holds its own `type` and `message`, and `request_id` sits at the top level.